Administrators rolling out a telemetry opt-out to Claude Code may wonder whether each developer has to confirm it in an approval dialog. For the value `1`, no dialog appears: Claude Code takes the value from the organization's managed settings and applies it without asking the user. The setting that behaves this way is the `DISABLE_TELEMETRY` variable in the managed `env` block.

```json
{ "env": { "DISABLE_TELEMETRY": "1" } }
```